Claude can apply an app aesthetic it has already produced to a different tool. Once a person likes how an app looks, they ask Claude to reuse that design elsewhere. Example requests are "Use this same design system for a reading list tracker" and "Make me a gift ideas app with this exact visual style." The hard work of defining the feel was done with the first app.